`#ref` is the suffix that pins a git-based plugin marketplace to a branch or tag when you add it in Claude Code with `/plugin marketplace add`. It works on both git source forms: a GitHub repository written as `owner/repo`, and a repository on any host written as its full clone URL.

```text
/plugin marketplace add your-org/plugins#v1.2.0
/plugin marketplace add https://gitlab.example.com/your-group/your-marketplace.git#v1.0.0
```